A solar-installation company's deploy script labels secrets by whoever added them, and a new hire cannot tell what kind of Claude credential `OPS_KEY_2` holds. The first characters of the value answer that.

| Prefix | Type | Where its scopes come from |
| --- | --- | --- |
| `sk-ant-admin01-` | Console Admin API key | The time it was created |
| `sk-ant-api01-` | Enterprise Admin API key | The choices made at creation |

Scopes are the permissions a key carries. A Console Admin API key receives its Compliance API scopes at creation and never gains more. For example, it holds `read:compliance_activities` if the Compliance API was on for the organization at that moment.

An `sk-ant-api01-` key whose scopes are all Compliance API scopes has a second name, Compliance Access Key. The prefix reveals the type only, so for such a key the new hire reads the actual scopes on the API settings page in claude.ai.